Identical opening text can mean different calls, so the status code matters. From a `limited` Claude Managed Agents cloud sandbox (beta), a 403 with this text marks a request that creates or updates a vault or vault credential. A 400 with it marks one of the remaining restricted calls in the 400 group, apart from fallback credit redemption and `mcp_oauth` credential validation, which have their own messages. The shared text from the Claude API begins `Requests sent from a sandbox with restricted network access are not allowed to use this endpoint.`